To let Claude split a project's work into separate threads and follow their output from one conversation, an administrator of Claude Desktop on third-party (3P) enables project chats. Three conditions have to hold: the app is at version 18.57950.1 or newer, tasks run on the device, and the device's applicable configuration source carries the enabling key with the value `true`. Nothing appears by default, because the setting begins off. That setting is named `projectCoordinatorEnabled`.